`multipart/form-data` is the encoding for `POST /v1/organizations/plugins`, the Claude Enterprise Plugins API call that creates a plugin. The form has three fields. `files[]` carries the plugin content, `marketplace_id` optionally names the destination marketplace, and `release_notes` optionally adds up to 5,000 characters that claude.ai shows in the version history and the API returns on the version. Four properties of the resulting plugin are read from the uploaded files instead: `name`, `display_name`, `description`, and `manifest_version`.